**Porting to Claude Models on Google Cloud (Google managed). We use Claude Sonnet 4.6 and Claude Haiku 4.5. Which of the two ID strings must I edit?**

Only the Haiku one. For the Claude 4.6 generation and later, Claude Models on Google Cloud (Google managed) shares the Claude API's format, so `claude-sonnet-4-6` needs no reformatting. Models from before that generation separate the snapshot date with `@` where the Claude API has a hyphen, following `claude-{name}-{major}-{minor}@{YYYYMMDD}`:

```text
Claude API:                     claude-haiku-4-5-20251001
Google Cloud (Google managed):  claude-haiku-4-5@20251001
```

The date itself is identical, and the single character before it is the whole edit. The `@` form doesn't apply to the Anthropic managed offering on Google Cloud, which keeps the hyphen.